A budget analyst spent months working in Claude for Government Web, the web app, and her agency has now set her up with Claude Desktop connected to Claude for Government. She has started copying old conversations into text files one at a time so that she can paste them into the desktop app.

The copying is unnecessary. Claude Desktop has an import built for people who used Claude for Government Web and now use Claude Desktop connected to Claude for Government. It copies their conversations, projects, and files from the web app into Claude Desktop.

She starts it in Claude Desktop: **Settings**, then the **Import & export** page, then **Import…**. Beforehand, she needs Claude Desktop 4.29.0 or later, about 10 GB of free disk space, and the same work email address on her Claude Desktop account as on her web app account.